**How do I tell whether my subagent tool description needs a rewrite for Claude Fable 5.2, or whether I'd be wasting an afternoon?**

Start with one test: does Claude Fable 5.2 launch more subagents than your tasks need? If it doesn't, leave the description as it is.

If it does, read your system prompt, skills and agent files first for lines telling the model to delegate. A new description pays off most in a harness that already invites delegation and where subagents take a large share of your tokens. With a plain description and nothing else in your prompts asking for delegation, you likely don't need one.

Make any change in new conversations only. Resuming a stored conversation after changing `tools` can fail the prefix check and return a 400 error.